# Worked example: preparing a long `-p` run of Claude Code on Linux

A team runs Claude Code non-interactively with the `-p` flag on a fresh Linux machine, signed in with a claude.ai account. The job builds code for hours, so it needs limits.

```bash
export CLAUDE_CODE_SYNC_SKILLS=1
export CLAUDE_CODE_SYNC_SKILLS_WAIT_TIMEOUT_MS=15000
export CLAUDE_CODE_TOOL_MEMORY_LIMIT=4G
export CLAUDE_CODE_TRANSCRIPT_LOCAL_GC=1
export CLAUDE_CODE_WARN_DISK_FREE_GIB=10
claude -p "Build the project and fix the failing tests"
```

**Skills.** `CLAUDE_CODE_SYNC_SKILLS` downloads the skills enabled for the claude.ai account and requires claude.ai authentication. Because this machine has never synced skills, the run waits for the skill list: 5000 ms by default, 15000 ms here. If the time runs out, the first query proceeds with the skills that have arrived.

**Memory.** The `4G` cap (v2.1.233 or later, Linux and WSL) applies to Bash and PowerShell tool commands, and to Monitor tool commands from v2.1.246. Sizes are plain digits, meaning bytes when alone, or followed by `K`, `M`, `G` or `T`. A value of `0` or `off` removes the cap. After the first process that Claude Code starts has turned the cap on or off, a changed value waits for the next launch.

**Transcript.** From v2.1.287, when the transcript file of a `-p` or Agent SDK session exceeds 5 MB, each compaction is followed by removal of the history from before it. From v2.1.296, the file is left alone if the saving would be under 10%. Resuming restores the same conversation either way.

**Disk.** From v2.1.304, Claude receives a system reminder stating the free space when the working directory's filesystem has less than 10 GiB. An unset variable, `0` or anything other than plain digits turns the reminder off.

The transcript and disk variables belong in the launching environment, as shown, because a settings `env` block does not activate them.